A home-made health script at a catering company only counts matching log lines and prints "healthy" when the count is above zero. It watches the connection between the company's menu-planning server and Claude Enterprise, and its author suspects that the test is too loose.

The suspicion is right. After a forward proxy setup for an MCP tunnel, the log of the tunnel client (the component that connects to Anthropic) has two conditions to meet, and they are the same on Helm and on Docker Compose. The `relay authenticated` lines must list the install's route names, and no `at capacity` line may appear. One filter brings up both kinds of line:

```bash
grep -E "relay authenticated|at capacity"
```

Because the pattern also matches the unwanted line, a count can't tell a pass from a failure. The script has to look for the route names and reject any `at capacity` match.